**Our prompt engineers pass drafts around with the Playground's Share feature all day. Will that workflow survive a move to CMEK?**

It won't in any workspace that uses your key. With customer-managed encryption keys (CMEK) on Claude Platform, the Playground in the Claude Console has both **Share** and **History** turned off in such a workspace. New prompts and responses aren't saved in the browser either.

Before you attach the key, tell your prompt engineers that they'll need another way to exchange drafts, and that they should copy out any prompt or response they want to keep, because the Playground won't hold on to new ones in that workspace.